# Decision Guide: Team Chat API or Chatbot API for a Zoom Integration

A Zoom Team Chat project has to settle early on one of two integration types. The Team Chat API is the user type, and its messages appear to come from an authenticated person. The Chatbot API is the bot type, and its messages come from a bot. According to the `build-zoom-team-chat-app` skill in the partner-built Zoom plugin for Claude, the two cannot be swapped for each other: a wrong early pick leaves auth, scopes and endpoints mismatched, and the implementation fails.

The skill matches use cases to APIs as follows.

| What the integration must do | Recommended API |
|---|---|
| Send notifications from scripts or CI/CD | Team Chat API |
| Automate messages as a user | Team Chat API |
| Act as an interactive chatbot | Chatbot API |
| Respond to slash commands | Chatbot API |
| Create messages with buttons or forms | Chatbot API |
| Handle user interactions | Chatbot API |

**When the job is posting notifications or speaking as a user,** the skill points to the Team Chat API. A deployment script that announces a finished build in a channel falls in this group.

**When people are expected to act on the message or talk to it,** the skill points to the Chatbot API. That API supports rich cards, which are messages that can contain buttons, forms, dropdowns and images. A build notice that carries a button for a teammate to click matches two Chatbot API rows at once: creating messages with buttons and handling user interactions.